**Making a direction hold for every chat in a Claude project**

A rule such as "Avoid jargon when possible" can be set once and then followed in all of a Claude project's conversations, operating together with whatever user preferences are already in place. The feature that does this is project instructions. The panel for them opens from the "Add" or "+" control beside "Instructions," and clicking "Save instructions" puts the text into effect for each chat in the project.